"Set up and govern Claude Code" is a page on Claude Academy, at academy.claude.com/products/code/setup, about deploying Claude Code across an organization from beginning to end. Its scope spans setup, governance, and rollout. The page gathers planning resources, including a deployment wizard, an enterprise admin guide, an Enterprise billing overview, and a communications toolkit, and it links to a set of reference guides on deployment, security, data handling, and monitoring.